A spreadsheet copilot raised the effort level partway through a session, by setting it on a message, when the user began a hard forecasting task. Later the history was summarized, and the developer wants to know which level the following turns use.

Under on-demand compaction on the Claude API (beta `compact-2026-09-04`), earlier messages are replaced by a signed `compaction` block. A per-message effort level that was set within those summarized messages does not survive. Until some later message sets a level, turns run at the request's top-level `output_config.effort`. If the request sets none, the model's default applies.

The copilot has two ways to hold its chosen level after the summary takes over: set the level again in a later message, or supply it as top-level `output_config.effort` on the requests that carry the block.